**`cost.total_duration_ms`**

`cost.total_duration_ms` reports a Claude Code session's elapsed time in milliseconds. Claude Code includes it in the JSON sent on stdin to a status line script, the script that produces the customizable bar at the bottom of the interface. The cost-tracking example scripts turn the value into minutes and seconds in three steps: divide by 1000 for total seconds, divide those seconds by 60 for minutes, and take them modulo 60 for the leftover seconds. In Bash:

```bash
DURATION_SEC=$((DURATION_MS / 1000))
MINS=$((DURATION_SEC / 60))
SECS=$((DURATION_SEC % 60))
```